A developer at a logistics company is writing a nightly script that pulls a record of what staff did in Claude into an internal dashboard. She has a key and a URL, and wants to know which headers every call needs.

The Claude Compliance API, which gives programmatic access to an organization's Activity Feed of events, requires the `anthropic-version` header on every request. Its value must be an available API version, for example `2026-10-21`. With a Compliance Access Key or an Admin API key carrying the `read:compliance_activities` scope, this cURL call returns the most recent event:

```bash
curl --fail-with-body -sS \
  "https://api.anthropic.com/v1/compliance/activities?limit=1" \
  -H "x-api-key: $ANTHROPIC_COMPLIANCE_ACCESS_KEY" \
  -H "anthropic-version: 2026-10-21"
```

She sets the version header once in her shared request helper, so each call under `/v1/compliance/*` carries it.